**Q: I figured Claude's reasoning happens in separate scratch space, so a nearly full conversation still leaves room for the answer. True?**

It isn't. Thinking tokens are output in the Claude API, and they draw on the same context window (1M or 200k tokens, depending on the model) as your tools, messages and Claude's text. Thinking is generated ahead of the text response, so it can use up the last of the space. If the limit cuts off the output during the thinking block, the turn is truncated and contains no text response at all.

Stripping old thinking, as the API does for Claude Haiku 4.5, doesn't rule this out, because the current turn's thinking still counts. For conversations that regularly approach the limit, server-side compaction is available in beta for Claude 4.6 and later models and Claude Mythos Preview.